**Q:** Two style things I always waffle on: when an equation deserves its own line, and how carefully to credit a known theorem. What does the math-olympiad skill do?

**A:** The math-olympiad plugin in Anthropic's claude-plugins-official repository has a convention for each, and its file presentation_prompts.md says they were lifted from the Aletheia samples. Display math, set on its own line, is for the equation that a step produces. Inline math is for the algebra that gets there. On credit, the rule is to cite precisely when invoking a named result. The file's example is "(Jacquet–Piatetski-Shapiro–Shalika, 1981)", giving authors and year, in place of a vague phrase such as "by a well-known theorem".